Engineers at a furniture retailer sign in to everything with their company single sign-on. One of them is prototyping a product-description writer and wants to reach Claude in Amazon Bedrock (`bedrock-mantle`) through that same login, with access that lapses by itself.

IAM assumed roles provide this. They offer identity-federated access, meaning that the corporate identity provider vouches for the user, and a session lasts 12 hours at most.

Once an administrator has configured the role, the engineer follows three steps:

1. Authenticate through the corporate identity provider.
2. Assume the IAM role, at which point AWS STS issues temporary credentials.
3. Sign requests to the Messages API with those temporary credentials.

Because of the 12-hour ceiling, one session cannot carry the prototype across several days. For long-lived access, the recommended path for Claude in Amazon Bedrock is a Bedrock service role.